An AI security server that ties its decision on a claude.ai upload to a person or group has the member's ID, email address and group names to work with, though each is present only when available. The server also learns which app was used. A conversation ID arrives only if the app sends one. All of these come in the file frame, the request used by file checks, an Inference hooks feature in beta for Claude Enterprise organizations.